# How to change the active matter in the regulatory-legal plugin

The regulatory-legal plugin in the anthropics/claude-for-legal repository includes a skill called matter-workspace. A matter workspace is a folder that keeps one client's or engagement's context apart from all others, and a slug is its lowercase, hyphenated name. Workspaces are off by default and turn on at cold-start for private-practice users. The steps below assume they are enabled.

**See what exists.** Run `/regulatory-legal:matter-workspace list`. The skill tells Claude to enumerate `matters/*/matter.md`, take each matter's status from the front-matter or first few lines, and print a table with these columns:

| Slug | Client | Matter type | Status | Opened | Active |
|---|---|---|---|---|---|

The active matter carries a `*`. Any `_archived/*` matters appear under a separate "Archived" heading.

**Move to another matter.** Run `/regulatory-legal:matter-workspace switch <slug>`. Claude is instructed to check that `matters/<slug>/matter.md` exists and, if it is missing, to offer `/regulatory-legal:matter-workspace new <slug>`. Otherwise it rewrites the `Active matter:` line in the practice-level CLAUDE.md, the plugin's practice profile, to `Active matter: <slug>` and displays the matter.md summary so that you can confirm it is the right matter.

**Work outside any matter.** Run `/regulatory-legal:matter-workspace none`. The instruction is to set `Active matter:` to `none — practice-level context only` and to confirm with you.

**Finish a matter.** Run `/regulatory-legal:matter-workspace close <slug>`. Claude is told to confirm that `matters/<slug>/` exists, add a "Closed" entry with today's date to the matter's `history.md`, and move the folder to `matters/_archived/<slug>/`. When the matter being closed was the active one, `Active matter:` is also reset to `none — practice-level context only`.